# Reading State Versus Changing It in the Zoom Apps SDK

The Zoom plugin's reference for `@zoom/appssdk`, the Zoom Apps SDK, puts methods that report on a meeting or user under Context APIs, and methods that deal with cameras, video and recording under Media APIs. Comparing them by topic shows which call reads and which call acts.

| Topic | Read with | Act with |
|---|---|---|
| Cloud recording | `getRecordingContext()`, field `cloudRecordingStatus` | `cloudRecording({ action })` |
| Participants | `getMeetingParticipants()` | `allowParticipantToRecord({ participantUUID, action: 'grant' })` |
| Camera and video | `listCameras()`, returns `{ cameras }` | `setVirtualBackground`, `removeVirtualBackground`, `setVideoMirrorEffect` |

**Recording.** `getRecordingContext()` returns both `cloudRecordingStatus` and `localRecordingStatus`. The action passed to `cloudRecording` is `'start'`, `'stop'`, `'pause'` or `'resume'`.

**People.** Each entry in the `participants` array from `getMeetingParticipants()` has `participantId`, `participantUUID`, `screenName` and `role`. `getUserContext()` returns `screenName`, `role`, `participantId` and `status`, with no `participantUUID` among its listed fields. Its `role` is `'host'`, `'coHost'`, `'attendee'` or `'panelist'`, and its `status` is `'authorized'`, `'authenticated'` or `'unauthenticated'`.

**Video.** `listCameras()` belongs to the Media category even though it returns data. The background setter takes base64 image data, and removing the background needs no arguments.

```javascript
await zoomSdk.setVirtualBackground({ imageData: 'base64-data' });
await zoomSdk.removeVirtualBackground();
await zoomSdk.setVideoMirrorEffect({ mirrorMyVideo: true });
```

**The meeting itself.** Three more Context methods only read. `getMeetingContext()` gives `meetingID`, `meetingTopic` and `meetingStatus`; `getMeetingUUID()` gives `meetingUUID`; and `getMeetingJoinUrl()` gives `joinUrl`.